**Preflight list for `/claude-api hillclimb`**

*Taking over a prompt-tuning project on the Claude API next week. What has to be confirmed about the measurement before the first round of changes?*

`/claude-api hillclimb` improves an app by repeatedly running a fixed eval, reading failures and changing something. Its must-pass checks before round 1 include these five:

1. The eval is sensitive enough to detect the win you want.
2. The mechanism behind the score, such as a memory store, tool or file, works end-to-end.
3. The headline number matches a recomputation from raw per-case results.
4. Baseline grading is fair and the expected answers are correct.
5. The model that served the requests and the runner's retry behavior are both verified.

Each of these has silently wrecked a run. On a broken measurement, you end up improving an artifact and shipping nothing.